Claude Sonnet 5.5 reached five platforms at its launch on September 28, 2026. They were the Claude API, Claude in Amazon Bedrock, Claude Platform on AWS, Claude Models on Google Cloud (Google managed), and Claude in Microsoft Foundry. The model ID announced with it was `claude-sonnet-5-5`. Claude in Amazon Bedrock and Claude Platform on AWS counted as separate entries on that list.